**I lowered `cleanupPeriodDays` in my user settings, yet my Claude Desktop and Cowork sessions from ages ago are still there. Shouldn't one retention setting cover everything?**

It doesn't by default. `cleanupPeriodDays` sets how many days Claude Code keeps transcripts, but sessions you started or last continued in Claude Desktop or Cowork are an exception. Claude Code keeps those transcripts past the period, whatever value you give the key outside managed settings, so editing your user, project, or local settings file won't remove them.

The exception has limits: the `cleanupPeriodDays` period still applies to those transcripts in some cases, such as under the HIPAA configuration. For sessions from Claude Desktop's Code tab specifically, a separate key, `desktopSessionCleanupPeriodDays`, lets you set an age limit in user or managed settings.